**Partial web scrapes in review-reputation**

The review-reputation skill in Anthropic's Small Business plugin tells Claude to mark reviews scraped from a public web page as partial. Its example label is:

> Yelp (web, partial): 6 — page shows most recent only

Claude then asks the owner once for an export, which the skill says takes two minutes and fixes every later run. The rule exists because public review pages paginate, truncate and reorder, so a report based on the first page can hide new complaints on later pages.